A computer science student is writing his first app that runs inside Zoom and does not know which call comes first.

The zoom-apps-sdk skill in the partner-built Zoom plugin for Claude says every Zoom App starts with `config()` from the Zoom Apps SDK. The `capabilities` array lists all the APIs the app will use:

```javascript
import zoomSdk from '@zoom/appssdk';

const configResponse = await zoomSdk.config({
  capabilities: [
    'getMeetingContext',
    'getUserContext',
    'shareApp',
    'openUrl',
    'authorize',
    'onAuthorized'
  ],
  version: '0.16'
});
```

The response holds three fields. `runningContext` names the Zoom surface the app is on, such as `'inMeeting'`. `clientVersion` gives the Zoom client version, shown in the skill as `'5.x.x'`. `unsupportedApis` is an array of the APIs not supported in that client version. He can log all three to see what his app has to work with.